**My background session in Claude Code crashed and came back, but the loop inside it never picked up again. Why?**

It was probably a self-paced loop, meaning a `/loop` with no fixed interval, where Claude chooses the wait before each iteration. In a background session, that kind of loop stops if its next wakeup comes due while the session's process isn't running, as can happen after a crash.

Check the transcript: once the process starts again, it shows a notice that the wakeup won't fire. To get the loop going again, reply to the session and ask Claude to keep it running.